**Five wrong assumptions about self-hosted Claude Managed Agents networking and credentials**

The egress gateway, `cma-egress`, is the proxy between the sandboxes of a self-hosted Claude Managed Agents deployment and the internet. These assumptions about the gateway and the server's credential storage are false.

**"A wildcard will cover all our download hosts."** The server's `egress.allowed_hostnames` setting takes exact public hostnames only. With the gateway on, sandboxes have no other route to the internet, and the gateway connects to nothing outside that list, so every host that agents' commands download from has to be named.

**"Our custom sandbox image needs no change."** An image you built yourself must start the worker through `cma-with-egress`.

**"On Docker Compose, `.env` decides which files load."** A `COMPOSE_FILE` variable in the shell takes priority over the `.env` line, so unset it. Extra Compose files belong on the `COMPOSE_FILE` line in `.env`. Keep `compose.config.yaml` free of an `egress` section, because `docker-compose.egress.yml` supplies the server's other `egress` settings.

**"On Kubernetes, the strictest network policy wins."** Policies add up: one policy that admits a connection is enough. The server chart upgrade that enables the gateway adds a policy admitting every source on port 8400, the API's port, which cancels a limit of your own. To retain it, set `egressGateway.ownAPIPortPolicy: true` in `cma-server-values.yaml`, and have your policies allow three sources on that port:

- your clients or load balancer
- the sandboxes and the dispatcher in the `cma` namespace
- pods with the label `anthropic.com/role: environment` in the `cma-server` namespace

**"One server can wall off two groups inside our secret manager."** The server writes vault credential secrets under one name prefix, and its single identity reads all of it. Separation takes one deployment per group, each with a separate identity and a separate prefix or key vault.